While reviewing a ranking script, a QA engineer named Hannah builds a test in which two vendors finish with exactly the same number. She needs to know which of them the test should expect as the winner.

The `supplier-selection` skill in Anthropic's StockPilot workshop (repository anthropics/cwc-workshops) normally picks the supplier with the highest score, a weighted mix of price, lead time and reliability. For equal scores it sets three tie-breaks in a fixed order:

1. Lowest `unit_price`.
2. Lowest `lead_time_days`.
3. Alphabetical `supplier_id`.

Hannah's test should expect the cheaper of the two tied suppliers. If their prices also match, it should expect the one with the shorter lead time. If that matches too, the ID decides, so SUP-03 would be picked ahead of SUP-04. Each rule comes into play only when the one before it leaves the tie standing.